`/corporate-legal:matter-workspace` manages matter workspaces in Anthropic's Corporate Counsel Plugin, and it is intended for multi-client private practice only. Its options are new, list, switch, close and none. Each workspace isolates one client or matter so that context does not leak from one to another.

```
/corporate-legal:matter-workspace
```